**The hosted MCP Registry runs on Google Cloud**

The hosted MCP Registry (in preview) runs on Google Cloud, and this determines where its HTTP verification request originates. When a publisher runs `mcp-publisher login http`, the fetch of `/.well-known/mcp-registry-auth` reaches the domain from Google Cloud addresses. There is no single fixed address that a publisher can allowlist per request. If the domain sits behind a geo-block or an IP allowlist that leaves out Google Cloud address ranges, verification fails.